The system prompt for a chess-club tournament app's review agent ends with a pleading line: "Please do not look things up online." Its author wants the agent to stick to the code and GitHub, and would prefer a setting over a request.

Claude Managed Agents, in beta under the header `managed-agents-2026-04-01`, lets an agent definition switch off individual tools of the `agent_toolset_20260401` toolset. Each entry in `configs` names one tool and sets `enabled` to `False`. This Python list disables `web_search` and `web_fetch`:

```python
tools = [
    {
        "type": "agent_toolset_20260401",
        "configs": [
            {"name": "web_search", "enabled": False},
            {"name": "web_fetch", "enabled": False},
        ],
    },
    {"type": "mcp_toolset", "mcp_server_name": "github"},
]
```

The list is passed as `tools` to `client.beta.agents.create()` in the Python SDK. The `mcp_toolset` entry for GitHub sits beside the toolset in the same list and refers to a server named `github` that the agent declares in `mcp_servers`.